**`oauth.authServerMetadataUrl` for MCP servers**

`oauth.authServerMetadataUrl` is a config option for MCP servers that was added in Claude Code 2.1.69. It specifies a custom OAuth metadata discovery URL for cases where standard discovery fails. In the same release, failures of claude.ai MCP connectors were changed to show a notification; previously a failed connector silently disappeared from the tool list.